# Exercises with answers: adapting the Compose files for a Claude Enterprise MCP tunnel

These problems assume a Linux host with Docker Compose 2.24 or later and Anthropic's reference tunnel stack, whose services are `setup`, `mcp-proxy` and `tunnel-client`.

**Exercise 1.** Create the deployment directory and its `data` directory on a fresh host. What changes if a tunnel stack already runs there from `mcp-tunnel`?

*Answer.* Run `mkdir -p mcp-tunnel/config && cd mcp-tunnel`, then `sudo install -d -m 0700 -o 65532 -g 65532 data`. With an existing stack of that name, choose another install name, since an identical name replaces its containers and can overwrite its files.

**Exercise 2.** Write the `setup` service, given the shared `hardening` anchor.

*Answer.*

```yaml
  setup:
    <<: *hardening
    image: ${PROXY_IMAGE:?}
    entrypoint: ["/setup"]
    command:
      - init
      - --api-url=https://api.anthropic.com
      - --output=dir:/data
      - --transport=relay
      - --tunnel-id=${TUNNEL_ID:?}
      - --tunnel-domain=${TUNNEL_DOMAIN:?}
      - --skip-token
      - --register-ca
    volumes:
      - ./data:/data
    profiles: ["setup"]
```

**Exercise 3.** The proxy config has `shutdown_timeout: 30s` and the client config has `drain_timeout: 60s`. Which `stop_grace_period` does each service get?

*Answer.* `mcp-proxy` gets 35s and `tunnel-client` gets 70s. Each grace period is longer than the service's own shutdown setting.

**Exercise 4.** Your team built both images for a forward proxy and pushed them to its registry. What do you change?

*Answer.* Edit `.env` so that `PROXY_IMAGE` names the `tunnel-gateway` build and `TUNNEL_CLIENT_IMAGE` names the `tunnel-client` build, both written as `<repository>@<digest>`. Then sign in to the registry on each host. Because `setup` runs `PROXY_IMAGE`, it uses the new `tunnel-gateway` build as well.